`claude-ssh-askpass` is Claude Desktop's SSH sign-in helper on macOS and Linux, the program that shows the OpenSSH client's prompts. If the operating system blocks it, an SSH remote session shows the card "This computer won't start Claude's SSH sign-in helper". Allow `claude-ssh-askpass` in the folder that **View details** names, then have the user try again. On Linux, a `spawn EACCES` error calls for one more check: the folder must not be mounted `noexec`.